**Reports can still go missing after mitigation**

Even a carefully configured async tools application on the Claude Messages API may not receive every report. Claude remains able to write text and follow it with a call to `wait`, its tool for pausing until a slow result comes in, and on some models text before a tool call can arrive as an empty `thinking` block. What an application can do is improve the odds, by offering a send-to-user tool and by answering wait calls with Anthropic's recommended text. The second measure varies by model: its benefit is smaller on Claude Fable 5 than on the others.